**Making an overnight Java job more persistent**

An unattended job that sends Claude API requests overnight might want to keep trying through a run of 5xx errors or dropped connections. Out of the box, the Anthropic Java SDK stops after two retries, three attempts in total. A different count is chosen when the client is built, through the `maxRetries` method:

```java
AnthropicClient client = AnthropicOkHttpClient.builder().fromEnv().maxRetries(4).build();
```

`AnthropicClient` comes from `com.anthropic.client`, and `AnthropicOkHttpClient` comes from `com.anthropic.client.okhttp`.